Grading with a model and grading with code each get a lesson in Claude Academy's course "Claude with Google Cloud's Vertex AI". They come after three lessons on evals, short for evaluations: what a typical eval workflow looks like, how to generate test datasets, and how to run the eval. A learner looking for these topics should open the course's "Prompt evaluation" module.